**Tracing an agent's tool calls back to the person who asked**

To learn which end user or tenant was behind a tool call or MCP activity in a Claude Agent SDK application, the identity has to travel with each request's telemetry. The method is to pass it per `query()` call as OpenTelemetry resource attributes, for instance `enduser.id` for the user and `tenant.id` for the tenant. IDs need percent-encoding first, because three characters are reserved in the attribute string: the comma, the space, and the equals sign. The environment variable that carries these pairs is `OTEL_RESOURCE_ATTRIBUTES`.